**`ManagedAgentsTextBlock::with()` after the PHP upgrade**

`ManagedAgentsTextBlock::with()` builds a beta Managed Agents text block, and in the PHP SDK for Claude API version `2026-10-21` it has no `type` parameter. The same holds for other classes whose required `type` has a single value.

```php
// Before
ManagedAgentsTextBlock::with(text: 'Hello Claude!', type: Type::TEXT);

// After
ManagedAgentsTextBlock::with(text: 'Hello Claude!');
```

A leftover `type:` makes PHP throw "Unknown named parameter". In a positional call, the arguments that followed `type` move up by one.